Airtable is described, in the listing for its plugin on the Claude plugin marketplace, as "the database and operations layer for your agents." The listing applies this description across several kinds of work. It names product, marketing, sales, ops and HR, and it also includes a custom business app as something the agents may be running.